**Getting Claude for Government audit events into Splunk or Microsoft Sentinel**

A security team that wants its SIEM or log management system to show who signed in to Claude for Government, whose role changed, which keys were created and which seats were assigned can collect those records on a schedule. The team runs a job that polls an HTTP endpoint, reads the audit events about administrative activity and passes each one on to the SIEM. That endpoint, which only allows reading, is the Claude for Government Compliance API.